# How to Re-authorize Sentry in the Sentry Triage Quickstart

In the Sentry triage quickstart (`managed-agents/sentry` in Anthropic's claude-quickstarts repository), the scheduled Claude Managed Agent reaches Sentry with an `mcp_oauth` credential held in a vault. The credential is created once. To authorize again, archive it and let setup make a new one.

## Steps

1. Find the vault ID in `claude-lock.json`, under `./vaults/sentry-triage.yaml`. That file records the agent, environment and vault that `ant apply` created during setup.
2. List the vault's credentials, archive the Sentry one and re-run setup:

```bash
ant beta:vaults:credentials list --vault-id <vault-id>
ant beta:vaults:credentials archive --vault-id <vault-id> --credential-id <credential-id>
./agents/setup.sh
```

3. Approve the grant in the browser. `oauth_setup.py` converts it into a new `mcp_oauth` credential and probes it with `mcp-oauth-validate`.

## Why archiving works

`setup.sh` lists the vault's credentials and skips OAuth if one already matches the MCP URL. Archived credentials do not appear in that list, so the script finds no match and starts the OAuth flow.

## Why the credential is replaced

Three fields on the credential are immutable: `mcp_server_url`, `token_endpoint` and `client_id`. The quickstart therefore replaces the credential and does not update it.

## What else the re-run does

`./agents/setup.sh` also publishes any agent changes through `ant apply`. When `.env` has a deployment ID, it runs `deploy.py`, which calls `deployments.update` to re-pin the deployment (the scheduled bundle that starts sessions) to the latest agent version and to resend the environment ID, `vault_ids` and first message. A deployment keeps the values it was created with, so this resend matters if the vault or environment was recreated, or if the org or project in `sentry-config.json` changed.